# Error reference: 400 responses from a Managed Agents session at its cap

A session budget in Claude Managed Agents (beta, header `managed-agents-2026-04-01`) is a hard ceiling on a session's list cost, meaning its consumption priced at public list rates. A session that reaches the ceiling goes idle with the stop reason `budget_reached`. Two 400 errors are tied to that ceiling.

## An event is rejected

**Cause.** The client sent something that would begin new work, for example `user.message`, while the session was at or over its budget. The error names the permitted events.

**Permitted events.** Four event types get through, all of which settle work already underway:

- `user.tool_confirmation`
- `user.tool_result`
- `user.custom_tool_result`
- `user.interrupt`

**What acceptance means.** A settled result is recorded, but no model request follows from it, and the session remains paused at its budget. Delivering a tool result is therefore not a way to restart the agent.

**Fix.** Change or remove the budget with a session update.

## A budget update is rejected

**Message.** `budget.max_list_cost must be greater than the session's consumed list cost`

**Cause.** The new `max_list_cost` was equal to or below what the session has already consumed. The rule is a strict inequality against consumption. The old cap plays no part in it, so a new cap may be larger or smaller than the previous one.

**How it happens.** A paused session has usually spent slightly more than its old cap, so a value derived from that cap can fall short. Copying the reported cost exactly can fail as well, because `usage.list_cost` is rounded to whole cents and can be a fraction under the exact figure that the check uses.

**Fix.** Read `usage.list_cost` from the session and add at least one cent. The amount is a string of US cents: if the session reports `"53"`, send `"54"` or more.